The Chameleon Control plugin for Claude includes three components. The first is a connector, itself named Chameleon Control, which links to ai.chameleon-smarthome.com. The second is a skill named `control`, which explains how to answer questions with that connector and how to connect it. The third is the `/project-health` command, which gives a weekly health report for one Chameleon project.